**Q: So I ran scVI to combine samples from several experiments, and they're still sitting apart from each other afterwards. What could be going on, and what do I change?**

This is the "batches don't mix" problem. The scvi-tools troubleshooting guide in Anthropic's Bio-Research plugin (anthropics/knowledge-work-plugins) points to too few shared features, strong biological differences between the batches, or technical issues. It lists four fixes. Begin by checking gene overlap between batches. Then use more highly variable genes (HVGs), selecting 4000 with the batch key supplied. You can also train longer, at 400 epochs, and raise the number of latent dimensions to 50.

```python
sc.pp.highly_variable_genes(adata, n_top_genes=4000, batch_key="batch")
model.train(max_epochs=400)
model = scvi.model.SCVI(adata, n_latent=50)
```